**How the OpenShell quickstart divides work between Anthropic and your machine**

Claude Managed Agents can run against a self-hosted environment, where the person deploying the agent supplies the sandbox for its tools. The anthropics/claude-quickstarts repository includes a quickstart that uses NVIDIA OpenShell, an open source runtime for agents, as that sandbox. Its setup guide is a skill named `openshell-sandbox`, kept at `managed-agents/self-hosted-sandboxes/openshell/setup-skill.md`. The skill takes a user step by step through six topics: checking the host, installing OpenShell, creating the agent and environment, running a first session, confirming that the policy held, and changing `policy.yaml` for one's own agent.

The design splits an agent in two. The agent loop stays on Anthropic's servers. The tool calls that the loop produces, such as the agent's bash commands and file operations, execute on the user's machine inside an OpenShell sandbox, and each session gets a sandbox of its own. What that sandbox may do is written in `policy.yaml`. OpenShell confines the sandbox to what the file allows, and enforcement happens outside the sandbox.

Inside each sandbox runs a worker, `ant beta:worker run`, which has to talk to Anthropic. Its reach is limited to six routes on `api.anthropic.com`. Four of them concern the worker's own session, and the remaining two concern work items in its environment, a work item being an entry in the environment's work queue. No other host is reachable from the sandbox in this demo.

The policy governs the sandbox and nothing beyond it. `web_fetch`, `web_search`, and MCP servers run on Anthropic's side and never pass through it.